**Habit tells me to attach `model` and `tools` to each message I send a Claude Managed Agents session. Right or wrong?**

That habit comes from the Messages API, where each turn of a Python loop repeats all three of `model`, `messages` and `tools`:

```python
response = client.messages.create(
    model="claude-opus-5-6",
    max_tokens=1024,
    messages=messages,
    tools=tools,
)
```

Claude Managed Agents (beta) puts those pieces elsewhere. The model, the system prompt and the tools belong to the agent definition:

```python
agent = client.beta.agents.create(
    name="Task Runner",
    model="claude-opus-5-6",
    tools=[{"type": "agent_toolset_20260401"}],
)
```

The `messages` array has no counterpart in your client. A session stores the conversation history server-side, so you send new events to it and do not pass the earlier turns back.